Months after his pull request to Anthropic's k12-teacher-skills project, a software engineer at an education company learns that his employer holds rights to what he wrote. When he signed, he had represented that he was legally entitled to grant the license. What is he supposed to do now?

He tells Anthropic. Under Section 8, "Notification," of the project's Individual Contributor License Agreement v2.2, each contributor agrees to notify Anthropic, PBC of any facts or circumstances they become aware of that would make their representations inaccurate in any respect. Those representations include being legally entitled to grant the license and each Contribution being the contributor's original creation. Because the wording is "in any respect," even a partial inaccuracy is covered, so the engineer reports what he learned about his employer's rights to Anthropic, PBC.